The lead engineer at a library-software company wonders whether a piece of Claude Platform paperwork deserves time this sprint. The company intends to offer Enterprise Frontier Safeguards (EFS) to its library customers, and it has a fixed book-blurb feature today.

The item in question is classifying offerings as promptable (open-ended instructions and open-ended output) or non-promptable (one or both reliably limited). It applies when offering EFS, or zero data retention (ZDR) on certain models, and it matters most in three situations:

- You want to serve end customers, meaning your own customers, who aren't eligible.
- One product uses Claude in more than one way, such as a recap and a chat.
- You plan to change what end customers can enter or see.

Some of the libraries aren't eligible, a chat will sit beside the blurbs, and an upload field is planned. All three situations apply, so the work belongs in the sprint.